Someone who wants Claude to act as a collaborator on data analysis can get dataset exploration, optimized SQL in any dialect, publication-quality visualizations and interactive dashboards from a single add-on. According to its listing, all four capabilities come together in one plugin. That plugin is called Data, and its page in the Claude plugin marketplace is claude.com/marketplace/plugins/data.